**Using Claude on cases with confidential discovery**

Claude can be used on legal discovery, but cases involving truly confidential information call for extra care. Trade secrets and highly sensitive personal data are examples of such information. For these cases, a lawyer should consider one of two approaches: redacting the sensitive details before uploading discovery documents to Claude, or using Claude only for the non-sensitive portions of discovery.